**Will my connected apps keep working after I move my personal Claude account into our Enterprise workspace? I also added a connector of my own.**

They won't carry over. Connections to apps and services are turned off when a personal Claude account migrates to a Team or Enterprise organization, and you reconnect each one from your organization account. Write down which apps you've connected before you move so that you know what to set up again. Your own custom connector takes more than a reconnect: you have to add it again in the organization account, and your organization's policy may not allow custom connectors you added yourself.